**`validate_archive`: status codes and remedies**

`POST /v1/organizations/plugin_marketplaces/validate_archive` checks an uploaded `.zip` of a marketplace directory in the Plugins API, which serves Claude Enterprise organizations only. The request itself can fail in two endpoint-specific ways:

- **`400`:** the body is not `multipart/form-data`; the `archive` part is missing, repeated, or not a file part with a file name; or some other form field is present. Fix the request and resend it.
- **`413`:** the `archive` part, or the body length the request declares, is over 32 MB. Validate the repository by URL instead, or trim the archive.